# Design note: choosing stable keys for a spend-by-identity table

**Context.** We load rows from the Claude API's Get Cost By Dimension endpoint (`GET /v1/organizations/analytics/cost`, in beta) with `group_by[]=actor` and need one key per identity.

**Key on the actor's type and identifier.** An actor's `type` is one of four values. We use `user_id` for `user_actor`, `service_account_id` for `service_account_actor`, `api_key_id` for `api_actor`, and `provider` with `subject` for `federated_actor`. For a summary by kind we add `actor_type` to `group_by[]`. It is filled only when requested, uses the same four values, and agrees with `actor.type` when `actor` is set.

**Federated subjects need no session merging on AWS.** There the `subject` is the IAM principal ARN, so a role counts as one actor across its sessions. On `gcp` it is the IAM principal identifier that Google Cloud reports, for instance `serviceAccount:<email>`, `user:<email>` or a `principal://...` URI.

**Email and name are display fields only.** `email_address` is the current address, including for most former members, but it is null for deleted accounts and system-minted service accounts and can be withheld once someone leaves. `name` becomes `"Deleted User"` for a deleted account, or for a former member when the organization hides removed users' names. Otherwise it is null if never set or if the address is withheld.

**Departed users keep their key.** `deleted: true` marks a deleted account or a user who is no longer a member of the organization or its associated organizations, and `user_id` remains for reconciliation.

**Null actors are summed, never deduplicated.** Null covers unattributable usage, and users' and federated identities' usage when the reader is a member who sees only some workspaces. Distinct identities that the server cannot render also read null, one row each.